An existing Anthropic commitment can be applied toward buying endpoint security and management software when the purchase is Tanium Cloud, which is sold through the Claude Marketplace. This option is conditional on the organization already holding such a commitment. Prospective buyers are directed by the listing to contact the team to work out which path suits their organization.